December 17, 2026, 5:00–6:00 PM PT, was the time slot given on Anthropic's claude.com site for a one-hour guest webinar about individual contributor work, meaning engineering work outside the people-management track. Although the event appeared on Anthropic's site, its listing states that the speaker's views are the speaker's own and do not represent Anthropic. The session belongs to the Guest Lecture Series on Engineering Leadership, and its title is "Back to Individual Contributor (IC)".